A pub-quiz generator needs to check its answers: find a source on the web for each question, then read the page to confirm the fact. The developer is about to install browser automation so Claude can do the looking.

Nothing in this job involves acting on a page, so two lighter tools fit. The web search tool suits finding sources on the web, and the web fetch tool suits reading pages that Claude can be pointed to. Both are server tools, which means the Claude API runs them and the developer has no browser to operate.

Claude's browser use tool (`browser_toolset_20260801`) is different in that respect, because the application must run the browser and execute every call. It becomes the right pick if the quiz generator has to act on pages, or meets pages that build their content with JavaScript.